**What an uploader controls in an Inference hooks file frame**

A caller who uploads a file can pick its name, sway its reported type and size, and send bytes that are malformed or crafted to attack a parser. An AI security server in Claude Enterprise's Inference hooks therefore treats each file frame, sent when a beta file check covers an upload, as untrusted. The name, which Anthropic may additionally clean or cut, arrives in `file_name`. The type and size arrive in `media_type` and `size_bytes`, with no guarantee that they fit the real file. The bytes arrive without any checking in the `data` field of `content`.